**Symlinked `.git/objects` breaks git reads on a self-hosted runner**

*Question:* Our setup symlinks `.git/objects` in the clones that Claude Code's self-hosted runner uses. Git reads now fail, and some git commands ask first. Which cases are affected?

*Answer:* Both symptoms come from a breaking change in Claude Code 2.1.348, dated December 15, 2026, which applies to git reads without workspace trust on the self-hosted runner. Those reads were changed to fail on a symlinked `.git/index` or `.git/objects` entry. They were also changed to ask first in three cases: for `git ls-remote`, after a prefix like `timeout`, and on Windows. Check your clones for symlinks in those two places before upgrading more runners.